Before building a metrics pipeline, it helps to know that Claude Code emits telemetry at all. Three environment variables and a single command answer that: `CLAUDE_CODE_ENABLE_TELEMETRY=1` turns telemetry on, `OTEL_METRICS_EXPORTER=console` sends the OpenTelemetry metrics to the console, and `OTEL_METRIC_EXPORT_INTERVAL=1000` sets the export interval. With those exported, the following command should produce printed metrics:

```bash
claude -p "hello world"
```

This test is the quick verification that the Claude Code ROI guide in anthropics/claude-code-monitoring-guide places first in its setup.